**Our codebase is stuck on Pydantic v1 for another quarter. I assume that blocks us from the 1.x release of Anthropic's Python library until we migrate?**

It doesn't block you. The `anthropic` Python SDK 1.x continues to support both Pydantic v1 and Pydantic v2, so the SDK upgrade can go ahead on your current Pydantic and the v2 migration can keep its own schedule.

The environment changes to plan for are elsewhere. Version 1.x requires Python 3.10 or newer, the `anthropic` requirement needs rewriting (for example to `anthropic>=1,<2`), and the HTTP layer is now `httpx2`, a fork of `httpx` that you declare as a dependency if you import it directly.